**When the Claude marketplace's DHS MCP gives me a number, how do I know where it came from? I'd want to reference it in a report.**

The result itself carries that information. According to its Claude marketplace listing, all results from the Demographic and Health Surveys (DHS) MCP include an appropriate citation made up of three elements: the survey, the country, and the year. The listing puts the DHS Program at more than 90 countries and 450+ nationally representative household surveys, and those three elements identify which survey a given fertility, mortality or nutrition figure belongs to.